**Hardly any users have noticed this bug, so it's low severity by definition, correct?**

That doesn't follow, at least under the `incident-investigate` checklists in Anthropic's claude-tag-oncall plugin. One of their severity questions asks whether data, money or safety is at risk, and an incident ranks high on that ground even when few users notice. The checklists name three kinds of case: data being lost, corrupted or exposed; payments taken or missed wrongly; and anything with a safety or legal edge. A fault that quietly charges a handful of customers wrongly would therefore rank high despite its small visible footprint. A team's own severity levels, recorded in the oncall memory during setup, take precedence over this generic reasoning.